A workflow with many tool calls involves one model round trip per call when each is handled separately. Claude Platform offers an alternative in which Claude invokes your tools from code running in the code execution container. Developers who want to avoid a separate round trip for every call should look at programmatic tool calling.